**Keeping a returning customer's usage history together**

When a customer comes back after their Linked billing connection ended, a fresh user profile would divide their usage history between two records. Claude Platform OAuth (beta) lets you avoid that by reusing the profile that you created originally, the one with the `uprof_…` ID. Direct the customer to the approval step with that profile, and skip any unlinking. This is the path for a profile whose Console status is **Unlinked**.